**Review comments: migrating an EKS service to Workload Identity Federation**

The change under review moves a service on Amazon EKS from a static Claude API key to Workload Identity Federation (WIF), where the Anthropic SDK exchanges an identity provider's JWT for a short-lived access token. It adds the federation environment variables, leaves `ANTHROPIC_API_KEY` in the container environment, and proposes deleting the key on merge.

**Token source: approved.** EKS projected service-account tokens are supported on AWS, as are STS web identity tokens. The equivalents elsewhere are Google-signed identity tokens from the Google Cloud metadata server and, for Microsoft Entra ID, Managed Identity through IMDS or Entra Workload ID on AKS.

**Key removal: reorder.** While `ANTHROPIC_API_KEY` is set, it overrides federation without any notice. For no downtime, confirm the federation rule matches the token with the key still in place, and run `ant auth status` to see the key win. Then unset it in the container environment, CI secrets and shell profiles, and rerun the command to see federation win. Delete the key at `platform.claude.com/keys/api-keys` only after the service runs on the federated token.

**Lifetime assumption: correct it.** The description promises one-hour tokens. The rule's `token_lifetime_seconds` defaults to 3,600, but the token gets the lesser of that and double the JWT's remaining life, with 60 seconds as the minimum. This keeps it from much outliving the upstream identity.

**Replay failures: add to the runbook.** A JWT with a `jti` claim is accepted once by default. A repeat appears as `jti_reused` at `platform.claude.com/keys/workload-identity?tab=history` in the Claude Console.